A podcast producer named Tomás records interviews over Zoom and has asked a freelance developer for an automated helper that transcribes each conversation. Before paying, he has two questions. Will his guests see the helper in the call, and can it get at the actual sound and picture?

The Meeting SDK Bot (Linux) guide in the partner-built Zoom plugin for Claude answers yes to both for bots built on the Zoom Meeting SDK. According to the guide, such a bot joins as a real participant, so it appears in the participant list alongside Tomás and his guests. It can also access raw audio and video data, which the guide says can be used for recording, transcription or AI processing. For his transcripts, the bot would subscribe to the raw audio and forward it to an AI pipeline.